An auto-provisioned Claude Code agent becomes a configured agent when an update request targets it or when an agent proxy profile is bound to it. In the Compliance API feed (GET `/v1/compliance/activities`), this promotion can be recognized by the value of `updated_fields`, which contains one entry alone:

```json
["is_virtual"]
```

The activity that carries this value is the same type that records ordinary changes to an agent's configuration, `ccr_agent_updated`.